A company sells a general workplace assistant built on Claude. Employees at client firms type anything and receive Claude's answer. The onboarding engineer plans to switch on Enterprise Frontier Safeguards (EFS) for every new client automatically.

That plan needs an eligibility check. The assistant is a promptable offering: its end customers (the company's own customers) give open-ended instructions and get open-ended output. In such an offering they hold something close to general API access to Claude, and they decide what Claude is used for. For that reason, each end customer has to be eligible for EFS at the point when the company first serves them with EFS.

Zero data retention (ZDR), offered on certain models, follows the same rule for promptable offerings. The onboarding flow should confirm eligibility per client before enabling either one.